**Runbook: cache writes have risen in a Claude Messages API service**

*Trigger.* `usage.cache_creation_input_tokens`, the number of tokens written to the prompt cache, is climbing while `usage.cache_read_input_tokens` falls or stays flat.

*Step 1: split the writes by lifetime.* Read `usage.cache_creation`. Its fields `ephemeral_5m_input_tokens` and `ephemeral_1h_input_tokens` together equal `cache_creation_input_tokens`. If the growth is in the 5-minute field and a recent deployment enabled a server tool such as web search, the writes may be expected even though nobody requested them, because server tool results are cached automatically.

*Step 2: ask the API where the prompt changed.* Cache diagnostics has the API compare consecutive requests and report the part of the prompt that diverged. Try it before inspecting payloads, since it covers many of the manual checks in the next step.

*Step 3: check the remaining causes by hand.*

| Check | A problem looks like |
|---|---|
| Content | A cached section is no longer identical across calls. |
| Markers | An explicit `cache_control` marker has moved to a different location. |
| Timing | Calls arrive after the cache lifetime has passed (5 minutes by default). |
| Size | The cached prefix is below the minimum token count for the model and platform in use. |

The size check matters after a change of model or platform, because the minimum depends on both.

*Step 4: fix and confirm.* If timing is the cause and the gaps are shorter than an hour, add `"ttl": "1h"` to the `cache_control` object and accept its additional cost. Then watch for `cache_read_input_tokens` to recover on repeated requests.